`python -m computer_use` runs a task in the computer-use-best-practices demo from Anthropic's claude-quickstarts repository and streams its output as it goes. That output includes dim thinking text, cyan tool-call lines, yellow tool-result lines and a `[usage]` line. A path of the form `trajectory: runs/...` is also printed. The demo's `first-run` skill, which guides new users, tells Claude to narrate what the streamed output means during the run and to point out the trajectory path once the run finishes.